An astronomy club's app explains each night's sky events using Claude Opus 5.5. Its maintainer sees that Claude Opus 5.6 has the same prices and assumes the upgrade means editing one string to `claude-opus-5-6`.

One prerequisite sits outside the code. Claude Opus 5.6 is a Covered Model, and Claude Opus 5.5 isn't. Neither are the other starting points for this migration, such as Claude Opus 5, Claude Opus 4.8 or Claude Sonnet 5.5. Claude Opus 5.6 requires 30-day data retention, with one exception: organizations eligible to use it with zero data retention (ZDR).

This counts as a breaking change because a request that worked on the old model can now fail. On the Claude API, a call that doesn't meet the requirement gets a 400 error. Before changing the ID, the maintainer should find out which retention arrangement the club's organization has.